# How to migrate off `read:compliance_org_settings` in the Claude Compliance API

An integration that reads an organization's settings through Anthropic's Compliance API calls this endpoint:

```text
GET /v1/compliance/organizations/{organization_id}/settings
```

If every call fails with HTTP 403, type `permission_error` and the message below, the key depends on a retired scope. A scope is a permission attached to an API key.

```text
Missing required scopes. Got: ['read:compliance_org_settings'] Needed one of: ['read:compliance_org_data', 'read:org_audit']
```

`read:compliance_org_settings` no longer authorizes any request, and you can neither select nor grant it when you create a key. The settings endpoint requires `read:compliance_org_data`, the scope that the other organization endpoints use. It also accepts `read:org_audit`, the read-only audit scope.

**Check whether you need to act.** The `Got:` list in the message shows the scopes on your key. A key that already carries `read:compliance_org_data` is unaffected by the retirement and needs no change. A Compliance Access Key (`sk-ant-api01-...`) whose only scope is the retired one fails on each settings call, so retrying does not help.

**Replace the key.** The scopes of a Compliance Access Key are fixed when the key is created, so you cannot add the new scope to the old key. Work in this order:

1. Create a new Compliance Access Key with `read:compliance_org_data` selected. Store the secret, because the full value is shown only once.
2. Update the integration to send the new key in the `x-api-key` header.
3. Delete the old key.

A deleted key cannot be restored, so call the settings endpoint with the new key before step 3. A Console Admin API key (`sk-ant-admin01-...`) created on the Claude Console's Admin keys page is no substitute, because it can't hold `read:compliance_org_data`.